During code review, a developer notices that replies from one Claude API endpoint never contain a thinking block, although every request sets `budget_tokens` and every call succeeds. The requests all finish with a few words of assistant text meant to steer the reply's format. Extended thinking requires the turn in progress to begin with a thinking block, and those words come first instead, so the API quietly runs the request without thinking. The trailing text is called a prefill, and it is the cause.